**Avoiding a match with an older report**

A lookup by name can return an earlier TRES Finance report if two runs used identical names, which defeats the purpose of checking whether the new export produced a row. Adding the date or a timestamp to the name avoids the collision. This is the reasoning behind the advice, in the `tres-report-create` skill of the TRES Finance plugin for Claude Code, to give every run its own `exportName`.